# Code review: a Python command hook for Claude Code's UserPromptSubmit event

This script reads the event's JSON from stdin and tries to stop deploy commands and prompts that come with files.

```python
import json, sys

data = json.load(sys.stdin)
if data["prompt"].startswith("/deploy"):
    print("Deploys are paused", file=sys.stderr)
    sys.exit(2)
if data["attachments"]:
    print("Send this prompt without files", file=sys.stderr)
    sys.exit(2)
```

**The prefix check is fragile.** A skill or custom command such as `/deploy staging` reaches this hook as typed, without the expanded skill content. In the VS Code extension, though, `prompt` can carry the open file's path or the selected text ahead of the command, and `startswith` then misses it. Matching on a command's name or arguments belongs in a `UserPromptExpansion` hook.

**Pastes change the text.** Content that collapsed to a `[Pasted text #N]` placeholder arrives expanded in place. Where Claude Code marks pasted text for Claude, it is enclosed by a `<pasted_content id="…">` line and a `</pasted_content id="…">` line, and any parsing has to allow for those lines.

**`attachments` is narrower than the script assumes.** The array requires v2.1.348 or later, so read it with `data.get("attachments")`. It covers images and documents sent with the prompt, and each entry has a `type` of `image` or `document` and may have a `media_type` and a saved image's `file_path`. Files referenced by path, as with `@`, are absent. `session_title` is conditional too, arriving when the session has a custom title.

**The sender may not be a person.** The hook also fires for session-scoped scheduled tasks including `/loop` iterations, background subagents reporting back, and messages from another session. Before v2.1.328, `command`, `http` and `mcp_tool` hooks also saw Code Mode output when code could run in the background.